**Our HTTP library already retries failed calls automatically, so I don't need extra logic for Claude's OAuth token endpoint, right?**

Don't rely on it. The Claude Platform OAuth token and pushed authorization request (PAR) endpoints can return a `429` or `5xx` response that has no string `error`, and an HTTP client's automatic retries might not run for such a response. Send each retry from your own code.

Use backoff between attempts. If the response has a `retry-after` header, wait at least as long as it says.

Two cases take priority over this rule. A `501` means Anthropic turned the endpoint off, so don't retry it. A failed refresh follows its own refresh-failure handling, whatever the status. The service is in beta, and behavior can change.